Back from three days of leave, Ingrid opens the escalations channel at the vacation rental marketplace where she supervises support. Her usual way of catching up is to scroll through every thread and jot down the ones that look unfinished.

Claude Tag, already triaging the channel, can be asked for the queue at any time. It can summarize what was posted over any period and say which escalations still need a person.

Ingrid asks in the channel: "@Claude, summarize what was posted here since Monday and tell me which escalations still need a person. Put host-side ones first." Host-side problems are what her team takes first, and another team would substitute its own priority kind of escalation. The period is hers to choose, so the same request works for a shift handover or a whole month.